Every time someone is turned away from Claude for Government on the agency network, the help desk gets the same question: "Which account am I supposed to use?" The help desk lead's workaround has been to ask a network engineer to open the gateway and read out its settings.

The question keeps coming because of how tenant restrictions work. The agency's proxy sends an allowlist of tenant IDs in the `Anthropic-Allowed-Tenant-Ids` header, and Claude for Government refuses any tenant that is not on it. The refusal does not tell the user which tenants are permitted, so users cannot work it out from the error.

Administrators should keep a record of the allowlist alongside the proxy configuration. With that record, help desk staff can answer a blocked user's question without anyone inspecting the appliance.